**How to check and tag a plugin without leaving a Claude Code session**

Plugin authors can do several release chores through `/plugin`, the plugin command of an interactive Claude Code terminal session.

1. **See what the session offers.** On Claude Code v2.1.337 or later, `/plugin help` writes the subcommand list inline. A subcommand missing from `/plugin`, for example `update`, is run from the shell as `claude plugin`.

2. **Validate the plugin.** Point the command at a path, and the validation result is printed inline:

   ```text
   /plugin validate ./my-plugin
   ```

3. **Create the release tag.** `/plugin tag` makes the tag the same way the shell command `claude plugin tag` does. The path is optional:

   ```text
   /plugin tag ./my-plugin --dry-run
   /plugin tag ./my-plugin --push
   ```

   The session version understands `--push`, `--dry-run`, and `--force`, which can be shortened to `-f`. Supply a different flag or an additional argument and Claude Code shows usage text in place of tagging.

4. **Confirm what is installed.** `/plugin list`, also available as `/plugin ls`, shows the plugins you installed from marketplaces, each with its version, scope and status. Add `--enabled` or `--disabled` to see a single state. If a row carries `run /reload-plugins to apply`, its enable state is still pending; `/reload-plugins` applies pending plugin changes without restarting the session.

When a `/plugin` subcommand asks for a `<plugin>`, give the plugin's `name` or the longer `name@marketplace`, where the second part identifies the marketplace the plugin comes from.